**Q: Which tools does the Files.com connector give Claude for handling files and folders?**

The Files.com MCP connector, listed in the Claude marketplace, includes these tools for files and folders:

- `Copy_File`
- `Create_Folder`
- `Delete_File`
- `Find_File`

Three of them have a file as their object, covering copying, deleting and finding, while `Create_Folder` is the one named for folders. Each name follows the pattern used across the connector's tool list, with a capitalized verb and a capitalized object joined by an underscore. Because the connector applies your existing Files.com permissions and access controls, Claude can use these tools only on files and folders that your connected account is authorized to use.